**`.claude/settings.local.json` for opting out of a project plugin**

`.claude/settings.local.json` holds Claude Code settings for you in one repository only, and it has higher precedence than the project's shared `.claude/settings.json`. Setting a plugin's id to `false` there opts you out of a project-enabled plugin on your machine:

```json
{
  "enabledPlugins": {
    "<plugin-id>": false
  }
}
```

The same `false` in `~/.claude/settings.json` wouldn't override the project file, because user settings rank below it.